A CI job for a Claude Code plugin needs a check whose exit code tells it whether to continue. Claude Code provides one that covers plugin manifests, marketplace manifests, and folders of skills, agents, and commands, and you can point it at either a single manifest file or a whole directory. The command is `claude plugin validate`, followed by the path and any options.

```bash
claude plugin validate ./my-plugin
```